Both user actions and the state of the token itself can break a refresh for an app that signs people in with their Claude accounts. On the user's side, the person may have unlinked the app or chosen **Log out of all devices** on claude.ai. On the token's side, the refresh token may be past its lifetime, or a newer one may have taken its place. Sign in with Claude, which is in beta, reports each of these as `invalid_grant`.